A provisioning plan that creates a Claude Enterprise group through the Admin API and then attaches roles with an update request will not work. The group arrives as a `direct` group holding no roles and no members, and the update endpoint edits nothing except the `name`. That name must have at least 1 character and no more than 255 when the group is made with `POST /v1/organizations/rbac_groups`, using an Enterprise Admin API key that has the `write:rbac_groups` scope.